A platform engineer at an insurance broker is filling in a request template in her team's HTTP testing tool so colleagues can fetch the members of their Anthropic organization. The template asks which headers to include and which are optional.

For the Claude Compliance API's List organization users endpoint, `GET /v1/compliance/organizations/{org_uuid}/users`, two headers are defined. `anthropic-version` is a string and is not marked optional. `x-api-key` is an optional string. A request can carry the compliance API key as a Bearer token in the `Authorization` header and omit `x-api-key`:

```bash
curl https://api.anthropic.com/v1/compliance/organizations/$ORG_UUID/users \
    -H 'anthropic-version: 2026-10-21' \
    -H "Authorization: Bearer $ANTHROPIC_COMPLIANCE_API_KEY"
```

In her template she always sends `anthropic-version`, here with the value `2026-10-21`, and marks `x-api-key` as optional.